**Relative path and `github` sources in a Claude Code marketplace**

`source`, a field of each plugin entry in a Claude Code `marketplace.json`, tells Claude Code where to fetch that one plugin, and you pick its form by where the plugin's files are stored. A relative path fits files that are inside the marketplace directory itself. A `github` source fits a plugin that is a GitHub repository of its own. The minimal values are:

```json
"./plugins/my-first-plugin"
```

```json
{ "source": "github", "repo": "your-org/my-first-plugin" }
```